**New to this. I thought `opus` in Claude Code always pointed to one fixed model. Did I get that wrong?**

Yes. `opus` and `sonnet` are aliases, short names that Claude Code resolves to specific models, and those resolutions are built into each Claude Code version. The model that new sessions start on by default is built in the same way. After developers upgrade, both can change, with no error and no edit to your organization's LLM gateway. An administrator who wants them constant sets `ANTHROPIC_DEFAULT_MODEL` for the starting model, which needs Claude Code v2.1.236 or later, and the `ANTHROPIC_DEFAULT_*_MODEL` variables, such as `ANTHROPIC_DEFAULT_OPUS_MODEL`, for what each alias resolves to.